An engineering lead keeps seeing too many tasks pile up in the "in progress" stage and wants a board that makes the overload obvious. The Canopy specification, `prompts/canopy/BUILD_PLAN.md` in Anthropic's archived riv2025-long-horizon-coding-agent-demo repository on GitHub, describes a Kanban board with this in mind. Each column can carry a WIP (work in progress) limit, and the board shows a visual warning tied to that limit.

Cards can be dragged between columns and reordered within one column. To find out who or what is causing the pile-up, the lead could use the quick filters for assignee, type and priority, or switch on swimlanes, which group cards into rows by assignee, epic or priority. A board filter shows either only the sprint's issues or all project issues. A second board for the same project is not part of the current design; the plan marks multiple boards per project as a future feature.